**Who deals with a broken tool parameter: server or client**

By default the Claude API holds each tool-input parameter until it is complete and validates it, and a broken one reaches the application as a single string value. In the alternative mode, fragments flow as they are generated and the client receives raw input that was neither validated nor coerced. The underlying defect is identical in both cases, and only the party that handles it differs. The per-tool switch to the second mode is `eager_input_streaming: true`. Tools marked `strict: true` remain checked under it on Claude Opus 5.6 and Claude Sonnet 5.6, where their input may come in one piece at the end.